**Our in-house HTTP wrapper talks to Claude. Can traces still line up?**

*Years ago we wrote our own PHP HTTP layer, and all Claude API requests go through it. Swapping in the Anthropic SDK isn't happening this quarter. What do we add so the API spans join our OpenTelemetry traces?*

One line, placed where you assemble the outgoing request headers:

```php
use OpenTelemetry\API\Trace\Propagation\TraceContextPropagator;

TraceContextPropagator::getInstance()->inject($headers);
```

The propagator is the OpenTelemetry component that carries trace context across a request. Its `inject` method takes the trace context of the currently active span and writes it into `$headers`. Send the Claude API request with those headers, and the API spans link to your trace. The technique applies to raw HTTP and to any client other than the Anthropic SDK. Run it while the span you want linked is active.